**Troubleshooting: activity missing from Cloud Audit Logs on Claude Models on Google Cloud (Anthropic managed)**

**Symptom: Messages API calls succeed, but no audit entries exist for them.**
Messages routes belong to the Data Access logs, which Cloud Audit Logs keeps off until you enable them. The same holds for batches, files, skills, models, and Claude Managed Agents resources such as credential vaults. Open the audit log settings of the Google Cloud project and turn on Data Access logs for `claude.googleapis.com`.

**Symptom: some routes are logged and others are not.**
Check which Data Access log types are selected. Routes differ in the type they use, so choose all of them.

**Symptom: encryption key activity appears although nothing was configured.**
This is expected. Encryption key routes, along with some other organization-level routes, go to the Admin Activity logs, the second log type, which is always on.

**Symptom: the logs show a colleague opening the Claude Console, but not the setting they changed.**
Opening the Claude Console appears in the Admin Activity logs, and later actions can be missed. The Compliance API fills this gap: once it is turned on, its Activity Feed records changes made in the Claude Console.

**Symptom: you can't find any entries for the offering.**
Look in the project under the service name `claude.googleapis.com`. A request that never passes through that service produces no entry there.